**Two ways the policy advisor guide reaches `/etc/openshell/skills/`**

NVIDIA OpenShell's policy advisor guide is a pair of files that belongs at `/etc/openshell/skills/`. Anthropic's `openshell-policy` quickstart, in the claude-quickstarts repository under `managed-agents/self-hosted-sandboxes/`, describes two routes by which the files can get there.

| | OpenShell's supervisor | The quickstart's sandbox image |
|---|---|---|
| Action | Installs the files itself | Copies the files in |
| Destination | `/etc/openshell/skills/` | `/etc/openshell/skills/` |
| Under the 0.1.2 docker driver | The files never arrive | Used in the supervisor's place |

The supervisor route fails under the OpenShell 0.1.2 docker driver for a specific reason: that driver runs the workload as non-root, with no capabilities, and the workload cannot be written to. The quickstart points to its `ISSUES.md` for this failure.

The image route works around it by carrying copies of the guide kept in the quickstart's `sandbox/openshell-skills` directory. Those copies come from one release, OpenShell v0.1.2, and are unmodified. The quickstart therefore tells users to swap them for the same two files from whichever OpenShell release they run.